**Q: How can I check how much quota or storage my Salesforce org has left?**

Call `GET /limits` on the Salesforce REST API, under the base path `${SALESFORCE_INSTANCE_URL}/services/data/vXX.0/`. The reference shipped with the `salesforce-api` skill in Anthropic's `claude-tag-plugins` repository says each org limit comes back as `{Max, Remaining}`. The limits it names are `DailyApiRequests`, `DailyBulkApiBatches`, `DailyBulkV2QueryJobs`, `DailyAsyncApexExecutions`, `DailyStreamingApiEvents`, `HourlyTimeBasedWorkflow`, `DataStorageMB`, `FileStorageMB`, `SingleEmail` and `MassEmail`. That list is partial, and the endpoint returns more. For storage, read `Remaining` under `DataStorageMB` and `FileStorageMB`; for API requests, read it under `DailyApiRequests`.